`phases`, on the `workflow_run.created` event in Claude Managed Agents (beta), lists the phases that a dynamic workflow declares, and the list can be empty. Today the phases run one at a time, in list order, each at most once, but the API doesn't promise this. A client should accept more than one open phase, a started phase that isn't in the list, and listed phases that never start. No events are sent for a phase that never starts, and this can happen even in a run that completes.